A developer building a meeting-notes service graphs the time her Amazon S3 bucket was last checked. The timestamp jumped twice on setup day and then moved about daily, and she wants to know what drives it.

Her bucket is customer-owned storage for Enterprise Frontier Safeguards (EFS, in beta). In the Admin API, `healthy` records whether it passed its latest check and `last_checked_at` records when. These events write the two fields:

1. The bucket is activated.
2. The bucket passes Anthropic's check before being attached as `safeguards_storage`.
3. On Claude Platform, the daily check runs and reaches a result.

The first two account for the setup-day jumps. The third has two conditions: it applies on Claude Platform, and it requires a result. On a day when the check reaches none, both fields keep their earlier values, so a flat stretch in her graph is possible.